# Which Get a Model Request Fits Your Platform?

Get a Model is the Claude Models API call that retrieves one model. Its path always ends in `/v1/models/$MODEL_ID`, but the host and the authentication depend on where you reach Claude.

**Choose the first form for the Claude API at `api.anthropic.com`.** An API key is sent as a bearer token.

```bash
curl https://api.anthropic.com/v1/models/$MODEL_ID \
    -H 'anthropic-version: 2026-10-21' \
    -H "Authorization: Bearer $ANTHROPIC_API_KEY"
```

**Choose the second form for Claude Platform on AWS.** The host includes an AWS region, curl signs the request with AWS SigV4 using your AWS credentials, and the workspace ID goes in a header.

```bash
curl https://aws-external-anthropic.$AWS_REGION.api.aws/v1/models/$MODEL_ID \
    -H 'anthropic-version: 2026-10-21' \
    --aws-sigv4 "aws:amz:$AWS_REGION:aws-external-anthropic" \
    --user "$AWS_ACCESS_KEY_ID:$AWS_SECRET_ACCESS_KEY" \
    -H "x-amz-security-token: $AWS_SESSION_TOKEN" \
    -H "anthropic-workspace-id: $ANTHROPIC_AWS_WORKSPACE_ID"
```

**Choose the third form for Google Cloud (Anthropic managed).** The project and the workspace are segments of the URL, and the bearer token is an access token printed by gcloud.

```bash
curl https://claude.googleapis.com/v1/projects/$ANTHROPIC_GOOGLE_CLOUD_PROJECT/locations/global/workspaces/$ANTHROPIC_GOOGLE_CLOUD_WORKSPACE_ID/invoke/v1/models/$MODEL_ID \
    -H 'anthropic-version: 2026-10-21' \
    -H "Authorization: Bearer $(gcloud auth application-default print-access-token)"
```

| Platform | Credential | Where the workspace appears |
|---|---|---|
| Claude API | API key as bearer token | Not sent in this command |
| Claude Platform on AWS | SigV4 signature and session token | `anthropic-workspace-id` header |
| Google Cloud (Anthropic managed) | gcloud access token | URL path |

The endpoint defines `anthropic-version` and `anthropic-workspace-id` as optional string headers. All three commands send `anthropic-version: 2026-10-21`, and only the Claude Platform on AWS command sends `anthropic-workspace-id`.